**After restarting cma-dispatcher a few times on GKE, I noticed one Sandbox has several nonce Secrets hanging around. Is that a leak or a bug?**

It is expected behavior on the direct path (`-claim-mode direct`), which the GKE add-on needs. A nonce Secret holds the per-sandbox value that the pod presents to cma-dispatcher to prove its identity. The dispatcher's only Secrets verb is `create`, so it cannot delete one that it wrote earlier.

As a result, each re-arm of a Sandbox after a dispatcher restart leaves that Sandbox's earlier nonce Secret in place. The older Secrets stay until the Sandbox itself is deleted, and they are then garbage-collected through their ownerReference to the Sandbox.